Result availability in the Message Batches API lasts 29 days, counted from `created_at` (when the batch was created) and not from `ended_at` (when processing finished). Time the batch spends processing therefore uses up part of the window. Once the 29 days have passed, the results can no longer be downloaded. Batch results also follow Anthropic's data retention policy.